`GET /v1/deployment_runs/{deployment_run_id}` retrieves one deployment run in Claude Managed Agents (beta). A deployment run is the record of a single attempt by a scheduled deployment to start a session. The path parameter is the run's ID, and one place to obtain it is a `deployment_run` webhook event, which carries the run ID as its `data.id`.

```
GET /v1/deployment_runs/drun_01abc124
```